**Matching a GEO study's organism to a reference genome**

An nf-core run on public sequencing data takes a reference genome, for example through `--genome R64-1-1`. R64-1-1 is the suggestion for yeast (Saccharomyces cerevisiae, S288C), while human studies get GRCh38, mouse studies GRCm39 and rat studies Rnor_6.0. The complete mapping is stored in the file `scripts/config/genomes.yaml`. These automatic, organism-based suggestions are a feature of the GEO/SRA workflow in the nextflow-development skill of Anthropic's bio-research plugin.